**Attaching a tunnel in the Console versus setting a header in a request**

Adding a tunneled Model Context Protocol server to an agent in the Claude Console means selecting the tunnel under **MCP servers** and filling in **Subdomain** and **Path**. That is the Claude Managed Agents route, and the beta header requirements for MCP tunnels on Claude Platform (research preview) name no header for it. The three listed values apply to the Messages API alone; they are the `mcp-client-*` family of `mcp-client-2025-11-20`, `mcp-client-2026-09-15` and `mcp-client-2026-11-21`.